On Claude Enterprise with a HIPAA-ready configuration, the Primary Owner has to apply the unified HIPAA configuration before an Owner can enable merged chat and Cowork. Organizations using customer-managed encryption keys (CMEK) have no such preliminary step, and an Owner could switch it on as of the announcement. Anthropic extended availability to both kinds of organization in an update dated December 15, 2026, covering the unified Claude experience.